**An existing setup token and your own MCP tunnel certificates**

A setup token lets its holder add or revoke a certificate authority (CA) on a Claude Enterprise MCP tunnel until the token is revoked or expires. If the tunnel already has one and you plan to use your own certificates, revoke the token and check the tunnel's CAs before you set up the certificates. "Your own certificates" covers two options: your own CA and your own server certificate. Once that's done, continue the Docker Compose deployment and skip the revocation step when it comes up later.